CMA_orchestrate_issue_to_pr and CMA_explore_unfamiliar_codebase are two of Anthropic's guided tutorials for Claude Managed Agents (CMA). The first teaches multi-turn steering along the chain issue → fix → PR → CI → review → merge, where PR is a pull request and CI is continuous integration, and it includes mid-chain recovery. The second teaches grounding in a codebase and how to add resources to a session that is already running, with this method:

```
sessions.resources.add
```